**Q: How do scheduled tasks get usage tags in Claude Desktop on 3P? Especially the ones Claude sets up for me mid-chat, where I never chose anything.**

For a task that you create, fill in the tags in the scheduled task's form. Each run of the task then gets the task's tags. For a task that Claude schedules, the tags come from the chat or session that made it, so a task scheduled from a chat whose `client` tag is Acme carries that same value. Usage tags are administrator-defined labels for seeing what work costs, and they're in beta. Tags on scheduled tasks require Claude Desktop 19.28495.1 or later, and the tag's `chatsAndSessions` field controls whether users can add it to tasks outside a project.